The term agent-loop hygiene refers to measures that stop long Claude API agent loops from compounding in cost: context editing (clearing old tool uses or thinking), compaction (server-side summarize-and-continue), client-side pruning (collapsing tool results to one-line extracts) and subagents (nested loops for bulky steps). They are relevant only if the workload's cost profile shows deep loops in which bulky results accumulate. A short loop never triggers them, and building them in adds pure overhead.